**Q: I assume the enterprise-search plugin makes Claude stop and check with me any time my wording is a bit vague. Is that how it works?**

No. The plugin's search-strategy skill, in anthropics/knowledge-work-plugins, names two cases where Claude should not ask for clarification. One is when the query is clear enough to produce useful results. The other is when the ambiguity is minor and can be resolved by returning results from multiple interpretations, in which case Claude is meant to cover those readings in the results rather than pose a question. The skill reserves clarifying questions for genuinely distinct interpretations that would produce very different results, or for ambiguity that would significantly affect which connected tools get searched.